Choosing where to stay can start with a destination and a set of dates, followed by a look at the matching hotels on a map. Choosing how to get there can mean placing several flight options next to each other for comparison. Inside Claude, both of these trip-planning steps are offered by the Expedia plugin, whose current availability covers US travelers.